**The three certificate options for a Claude Enterprise MCP tunnel**

An MCP tunnel's certificate options are considered in order, and the first that fits is chosen. CA stands for certificate authority.

1. **Your own server certificate** is for cases where the CA key must stay out of the deployment. You create a dedicated CA, and you issue and renew the certificate.
2. **Your own CA** is for a deployment that can't have a setup token or access to `api.anthropic.com`. You create the CA, and its key is in the deployment.
3. **Setup token** applies when neither of the others fits. The CA key is in the deployment.